Wedding planners use a seating app in which Claude rearranges hundreds of guests across tables from a loose list of wishes. Now and then a guest lands at two tables, and nobody notices until the chart has already been overwritten.

Complex, open-ended work like this is where Claude can make mistakes, and Agent Skills (instruction folders with optional scripts that Claude runs) have a pattern for it called plan-validate-execute. Claude does not edit the chart straight away. It first writes down what it intends to do in a structured format, and a script checks that plan before anything is carried out.

The Skill's `SKILL.md` lays out five stages in order: analyze → create plan file → validate plan → execute → verify. For the seating app, the validation script would reject a plan with a duplicated guest while the real chart is still untouched.